Placing an order, moving cash and altering an account are all outside what Claude can do through its link to Clear Street accounts, according to the marketplace listing for that link. Users can ask about holdings, positions, orders, trades and profit and loss, but the access is read-only. The listing making this claim is the one for the Clear Street Studio connector.